A newly created Claude Enterprise organization starts with Claude able to run code and build files, yet with network access switched off. An owner who wants Claude's code to reach the network turns on Allow network egress in Organization settings > Capabilities, where network controls such as domain whitelisting are also configured. Owners can disable the whole capability on that page through its toggle, labeled Code execution and file creation.